**The `#!` line of a Claude Code helper script on macOS and Linux**

The `#!` line, the first line of a script that names its interpreter, should hold the interpreter's full path in an Enterprise Admin Console helper script that Claude Code in the terminal runs on macOS or Linux. This covers the **Helper script** and the **OTLP headers helper script**. A suitable first line is:

```bash
#!/bin/bash
```

Do not begin the script with `#!/usr/bin/env`. The interpreter on this line must also be a file that the developer's account can't change.